# Decision Guide: Does This Request Belong to the MCP Infrastructure Working Group?

The Infrastructure Working Group (Infrastructure WG) of the Model Context Protocol (MCP) project looks after the project's shared tooling. These questions sort out whether a request falls to it.

**Is the request about a rule, or about carrying out a rule?** Governance defines who can do what in MCP, and the Infrastructure WG implements those decisions with standard tools and workflows. A request to alter governance policy, approval requirements, voting rules, moderation policy or communications policy, or to decide who holds a role, is outside the group's scope.

**Does it concern one of MCP's shared services?** There are three: planning at https://plan.modelcontextprotocol.io, voting at https://voting.modelcontextprotocol.io and meetings at https://meet.modelcontextprotocol.io. Improving them is in scope, and the Infrastructure WG does so together with their current owners. An improvement to the voting service qualifies, while a change to the voting rules does not.

**Is it about an SDK?** The SDK WG and SDK maintainers get shared tools from the Infrastructure WG for repository setup, access, CI and publishing. Responsibility for the SDKs and their releases stays with the SDK maintainers.

**Is it about another Working Group or Interest Group?** Those groups receive tools for group setup, membership, communication and infrastructure, but each one remains responsible for its own work and services.

**Is it a design, content or planning question?** Protocol design, SDK design, release decisions, website content and the roadmaps of other groups are all out of scope.

**Is the infrastructure for someone outside the project?** The Infrastructure WG does not cover infrastructure for individuals, companies or third-party MCP deployments.